Someone who keeps Terraform-compatible configurations and wants to plan them, apply them and destroy them while working in Claude Code can do so through a plugin in the Claude marketplace. Its listing puts the capability this way: "Plan, apply and destroy your Terraform-compatible configurations from Claude Code." That plugin is Turf, an OpenTofu-based infrastructure-as-code tool.